**One request that lets Claude Sonnet 5.5 reason and call tools**

To have Claude Sonnet 5.5 think about a problem and also call your tools, put six arguments in a single request: the model ID, an output limit with room for thinking tokens, the adaptive thinking setting, an effort level, the tool definitions and the messages. In Python, given a `tools` list and a `user_message`:

```python
import anthropic

client = anthropic.Anthropic()
response = client.messages.create(
    model="claude-sonnet-5-5",
    max_tokens=16000,
    thinking={"type": "adaptive", "display": "summarized"},
    output_config={"effort": "xhigh"},
    tools=tools,
    messages=[user_message],
)
```

The method doing the work is the Anthropic Python SDK's `client.messages.create`.